**Q: I heard the Bio-Research plugin has a helper that does the whole scvi-tools prep in one go. So once I run it, the data is already registered with the model?**

The helper exists, but registration remains a separate step. The scvi-tools skill in Anthropic's Bio-Research plugin provides `prepare_adata()` in `scripts/model_utils.py`. It handles mitochondrial QC filtering, cell and gene filtering, storing counts in a layer, selecting highly variable genes (HVGs), and subsetting to them. HVG selection is batch-aware if `batch_key` is provided. Afterwards you still call `setup_anndata` for your chosen model:

```python
from model_utils import prepare_adata

adata = prepare_adata(
    adata,
    batch_key="batch",
    n_top_genes=2000,
    min_genes=200,
    max_mito_pct=20
)

import scvi
scvi.model.SCVI.setup_anndata(adata, layer="counts", batch_key="batch")
```